**Which error signals a timeout in the Anthropic TypeScript SDK?**

*I'd like to show users a "took too long" message. What do I catch, and why does it arrive much later than the `timeout` I configured?*

Look for `APIConnectionTimeoutError`. It is a subclass of `APIConnectionError`, so a check for that broader class matches timeouts as well.

The delay comes from retries. In `@anthropic-ai/sdk`, the `timeout` option limits a single attempt. When an attempt goes over, the SDK tries the request again, twice by default. `APIConnectionTimeoutError` is thrown when the final attempt times out too. To get the error after the first timed-out attempt, disable retries with `maxRetries`:

```typescript
import Anthropic from "@anthropic-ai/sdk";

const client = new Anthropic({ timeout: 60 * 1000, maxRetries: 0 });
```